**Finding design patterns when writing a skill**

An author whose Claude skill runs a multi-step process needs patterns for sequential workflows and conditional logic, and those are in `references/workflows.md`. An author whose skill must meet a specific output format or quality standard needs template and example patterns, and those are in `references/output-patterns.md`. Both guides are named under the heading "Learn Proven Design Patterns" in the skill-creator skill, part of the financial-analysis plugin in `anthropics/financial-services`.